**Q: PDFs uploaded to projects, Outlook, Cowork on the desktop, attestations. Yes or no for each under Claude Enterprise CMEK?**

With a customer-managed encryption key (CMEK) on Claude Enterprise:

- **Project attachments:** Yes, and chat attachments too.
- **Claude for Outlook:** Yes. Office agents are encrypted with your key, and this is one of them.
- **Cowork in Claude Desktop:** Yes.
- **Security posture attestations:** Only partly. The comments are encrypted with your key, but the rest of each attestation isn't.

Two items you didn't ask about are also covered. Claude Science, which is in beta, is encrypted with your key, and backups and snapshots inherit the key.